**How to Fetch a Review Item and Read Its Attribution**

These steps use Get Review Item, an endpoint of Anthropic's beta Compliance API that returns a message Anthropic flagged for your organization to review, along with that message's request and response.

1. **Build the path.** Put the item's ID in place of `{item_id}` in `/v1/compliance/review/items/{item_id}` and use the GET method.

2. **Check for a user profile.** A message that was recorded with a user profile calls for one more piece: send the profile's ID in the `anthropic-user-profile-id` header. With placeholders, the request line and that header look like this:

```
GET /v1/compliance/review/items/{item_id}
anthropic-user-profile-id: <profile ID>
```

3. **Know the four kinds of actor.** In this API, an actor is whoever a message is attributed to, and the type that expresses it is `BetaComplianceReviewActor`. It is one of `BetaComplianceReviewUserActor`, `BetaComplianceReviewAPIActor`, `BetaComplianceReviewServiceAccountActor` or `BetaComplianceReviewFederatedActor`, so code that handles attribution has four cases to cover.

4. **Handle the provider for a federated actor.** `BetaComplianceReviewFederatedActorProvider` describes the cloud account that a federated actor called from. Two variants exist: `BetaComplianceReviewAWSProvider` and `BetaComplianceReviewGCPProvider`.

As an example, a message attributed to a federated actor that called from an AWS account corresponds to `BetaComplianceReviewFederatedActor` as the actor type and `BetaComplianceReviewAWSProvider` as the provider type. Had the call come from a GCP account, the provider type would be `BetaComplianceReviewGCPProvider`.